**Q: While reviewing a pull request I found `inference_geo` in a Claude API request. What is it, and does it affect our bill?**

That parameter comes from the data residency controls Anthropic introduced on February 5, 2026. `inference_geo` lets a developer specify where model inference runs. It can affect cost: US-only inference was offered at 1.1x pricing for models released after February 1, 2026. The release date of the model is the condition to check. Claude Opus 4.6 (launched February 5, 2026) and Claude Sonnet 4.6 (launched February 17, 2026) both came after that cutoff, so a request choosing US-only inference on either fell under the 1.1x multiplier.